**Plugins**

Plugins are shareable packages that bundle skills, connectors, and more. Skills are reusable instructions, scripts, and resources that teach Claude a task, and connectors give Claude access to tools and data. A plugin can serve chat, Cowork, and Claude Code. Choose one when the goal is to share a ready-made Claude setup with a whole team.